### Monitoring missed a budget pause

*My dashboard watches session-level state for `budget_reached`. A multiagent session ran out of money, but it kept showing `requires_action`. Why, and should I reply or raise the cap first?*

A pending ask outranks the cap. In Claude Managed Agents (beta), when one thread is waiting on `requires_action` and another is paused at `budget_reached`, the session reports `requires_action`.

The waiting request still needs your answer, and you can send it without changing the budget. An answer is a settle event, one that settles work already in progress, such as `user.tool_confirmation`, `user.tool_result` or `user.custom_tool_result`. The budget doesn't block these. The result is recorded without triggering a new model request, so the paused work continues only after you change or remove the budget.